**Example cURL request for a cursor-based Activity Feed read**

*Working curl for Compliance API activities with a cursor?*

This request reads the Claude Compliance API Activity Feed from a saved position:

```bash
curl --fail-with-body -sS -G \
  "https://api.anthropic.com/v1/compliance/activities" \
  -H "x-api-key: $ANTHROPIC_COMPLIANCE_ACCESS_KEY" \
  -H "anthropic-version: 2026-10-21" \
  --data-urlencode "limit=5000" \
  --data-urlencode "before_id=activity_01DeFgHjKmNpQrStUvWxYzAb"
```

Replace the `before_id` value with the `first_id` returned by a previous response; the results are activities newer than that cursor. The key travels in the `x-api-key` header and needs the `read:compliance_activities` scope, whether it is a Compliance Access Key or an Admin API key. `limit=5000` asks for the largest page allowed, and `-G` sends the encoded values as query parameters.